**I have a `clls_...` ID from the list call. What now?**

*First week on the Claude Compliance API. I can list Cowork sessions that ran on people's laptops, but I only see metadata.*

Add `/messages` to the session's path to get its transcript. This works for local sessions, meaning those on a user's machine, such as Cowork or Claude Code. It requires a Claude Enterprise organization and a Compliance Access Key with the `read:compliance_user_data` scope; an Admin API key returns 403.

```bash
curl --fail-with-body -sS \
  "https://api.anthropic.com/v1/compliance/apps/sessions/local/clls_01HxKpLmNoPqRsTuVwXyZaBc/messages" \
  -H "x-api-key: $ANTHROPIC_COMPLIANCE_ACCESS_KEY" \
  -H "anthropic-version: 2026-10-21"
```

Substitute your own session ID. Be careful where the output lands: URLs, credentials, and personal data come back unmasked, so treat the response as sensitive.